**Decision Guide: When canvas-design Has Claude Add Material and When It Does Not**

The canvas-design skill (skills/canvas-design/SKILL.md in Anthropic's anthropics/skills repository) is a set of instructions for Claude to make visual art in .pdf or .png form. The art expresses a design philosophy, an aesthetic worldview that Claude writes beforehand as a .md file. Once a first canvas exists, the skill's instructions depend on the situation.

**Is Claude refining the page it has made?**
Then more graphics are to be avoided. The skill wants the existing work refined until it is extremely crisp, with full respect for the design philosophy and for the principles of minimalism.

**Is the idea to apply a fun filter or refactor a font?**
The skill steers Claude away from both. The thing to consider instead is how to make the composition already on the canvas more cohesive with the art.

**Is Claude's instinct to call a new function or draw a new shape?**
During refinement, that instinct is the signal to stop. The skill supplies a question to ask in its place: "How can I make what's already here more of a piece of art?"

**Have additional pages been requested?**
In that case the skill's "MULTI-PAGE OPTION" applies, and new material is called for. Claude is to create more creative pages that follow the lines of the design philosophy while being distinctly different as well. The pages are bundled in the same .pdf or delivered as many .png files. Without a request for more pages, the skill calls for one single page.